**Lining up your next prompt while Claude is busy in VS Code**

There is no need to wait for Claude to finish before you write your next request in the Claude Code VS Code extension. Type it and send it during the work in progress. Whatever text was selected in the editor at the moment of sending stays attached to that prompt, even if you select something else afterward. A prompt sent this way is called a queued message.